The decision to approve a pull request stays with a person, even when Anthropic's review agents have already examined the change. What the agents contribute, according to Anthropic, is closing the gap so that human reviewers can cover the code being shipped. This division of work applies to Code Review, the Claude Code feature, which reports bugs on a pull request but will not approve it.